**Q: Career planning with AI: what's it good at, and what's on me?**

Research, brainstorming and practice are where AI excels, according to the "AI in career planning" lesson in Claude Academy's AI Fluency for Students course. You could ask Claude to look into the day-to-day realities of a role, to brainstorm careers that use your major's skills in a different way, or to coach you through interview practice. Strategy is on you. The lesson is explicit that you must drive it, since career planning pairs the AI's information gathering with self-knowledge and values that only you can bring.